Finding out which resources a server holds starts on the client side in the Model Context Protocol (MCP), version 2026-07-28. The client issues a request whose method is `"resources/list"`, setting `jsonrpc` to `"2.0"`, giving it an `id` of type `RequestId`, and passing `params` typed as `PaginatedRequestParams`. None of these four fields is optional. The schema's name for this client-to-server message is `ListResourcesRequest`.